"Who issued our certificates in the first place?" is the question that a golf resort's developer has to answer before the tee-time assistant can reconnect. Its state folder is gone from the main machine, with no current backup.

The answer selects the repair for a Claude Enterprise MCP tunnel whose Docker Compose `data/` is being rebuilt. Once the directory exists again and the connect token is stored, with the stack not started, the certificates return in one of these ways:

* **A certificate authority (CA) that setup created:** run setup with a new token on the first host.
* **Your own CA:** copy it in on the first host.
* **Your own server certificate:** copy it in on any host.

The resort let setup create its CA, so the developer asks an Owner for a setup token. An added host copies the certificate from the first host instead, unless it uses your own server certificate.